**Q: Some older clients hit my MCP server with no `MCP-Protocol-Version` header at all. Do I have to turn them away?**

That depends on whether you support them. The header was not defined in Model Context Protocol (MCP) versions earlier than `2025-06-18`, so clients implementing those versions may omit it. Under revision 2026-07-28 of the Streamable HTTP transport, a server that supports such clients MAY treat a request without the header as protocol version `2025-03-26`. This is permitted, not required.

If your server does not support clients on versions before `2025-06-18`, the fallback does not apply: it MUST reject any request that lacks the header. Clients on revision 2026-07-28 must send `MCP-Protocol-Version` on every POST.